At a busy café, customers pay by scanning a printed code beside the till. The manager, whose café is a Razorpay merchant, wants to follow what came in through those codes and asks what Claude can look up about them.

Tracking QR code transactions is one of the abilities that the Razorpay plugin for Claude lists, and five of its tools concern QR codes:

```
fetch_qr_code
fetch_all_qr_codes
fetch_qr_codes_by_customer_id
fetch_qr_codes_by_payment_id
fetch_payments_for_qr_code
```

Two of the names contain `_by_`, one referring to a customer ID and the other to a payment ID. Two others look alike but run in opposite directions: `fetch_qr_codes_by_payment_id` names QR codes as the thing fetched, and `fetch_payments_for_qr_code` names payments. The manager's question about money received through a code lines up with that last name.